**Q: A colleague mentioned that Claude's memory got an upgrade. Which subscription do I need to get it?**

You don't need a particular one. The improved experience for memory from chats is available on all Claude plans: Free, Pro, Max, Ultra, Team, and Enterprise. Being on one of those plans doesn't guarantee that you have it, though, because a small number of users on the same plans still use the legacy experience, the earlier version of memory. Your settings tell you which applies. Seeing Settings > Memory, or a "Generate memory from chats" setting in Settings > Your Claude in the updated Settings layout, means you have the new experience.